**Writing values into a PDF with one documented command**

An Agent Skill that fills PDF forms needs a step that puts field values into the document. In an example Skill, the instructions pair a brief statement of purpose with the full command line, so Claude is given the script path and the argument order:

```bash
python scripts/fill_form.py input.pdf fields.json output.pdf
```

The bundled utility script that Claude runs for this step is `fill_form.py`.